**Sessions and what sits under them in the Claude API beta**

The Claude API beta reference groups its session endpoints under the path `/v1/sessions`. In the paths below, a name in braces, such as `{session_id}`, is a placeholder for the ID of a particular object.

Six endpoints act on sessions themselves. `POST /v1/sessions` creates a session and `GET /v1/sessions` lists sessions. The path `/v1/sessions/{session_id}` addresses one session: `GET` fetches it, `POST` updates it and `DELETE` deletes it. Archiving is a separate call, `POST /v1/sessions/{session_id}/archive`.

Three kinds of object are nested beneath a session: events, resources and threads.

Events use one path for two operations. A `POST` to `/v1/sessions/{session_id}/events` sends events, and a `GET` to the same path lists them. Streaming has a longer path, `GET /v1/sessions/{session_id}/events/stream`.

Resources have a collection path and an item path. `POST /v1/sessions/{session_id}/resources` adds a resource to the session, and `GET` on that path lists the session's resources. Appending an ID gives `/v1/sessions/{session_id}/resources/{resource_id}`, where `GET` retrieves the resource, `POST` updates it and `DELETE` removes it.

Threads are listed with `GET /v1/sessions/{session_id}/threads`. A single thread is fetched with `GET /v1/sessions/{session_id}/threads/{thread_id}` and archived with `POST /v1/sessions/{session_id}/threads/{thread_id}/archive`.

Both a session and a session resource are updated with `POST` on the path that carries the object's ID. Both a session and a session thread are archived with `POST` on a path ending in `/archive`.